Search boxes that look up projects, artifacts, members, or similar items by name send the typed terms in the request URL. This holds on the web and in the apps. In a Claude Enterprise organization with a customer-managed encryption key (CMEK), those terms might be recorded in logs outside the key. The Claude mobile apps have such a box: the search panel in the side menu.